**I assumed TRES's backend match suggestions cover both invoices and bills. Is that how tres-invoice-bill-matching uses them?**

No, they cover invoices only. For an inflow, this TRES Finance plugin skill has Claude try TRES's pre-computed, ranked suggestions first:

```graphql
query Suggest($subTxIds: [String]!) {
  subTransactionToInvoiceMatchSuggestions(
    subTransactionId_In: $subTxIds, minScore: 0.3, ordering: "-score", first: 10
  ) {
    results {
      id score confidenceTier
      scoreBreakdown { txHashMatch primaryMatchFactors }
      invoice {
        id invoiceId invoiceNumber customerName origAmount balance dueDate billingStatus
        integration { integratedApp companyName }
      }
    }
  }
}
```

Each result returns a `score`, a `confidenceTier` and a `scoreBreakdown`. According to the skill, the schema exposes no backend bill-suggestion query, so for an outflow, which is matched to a bill, Claude skips this call and goes straight to the fallback search of `erpBills`.